Say your project on Claude Models on Google Cloud (Anthropic managed) needs a new workspace for a prototype, and you want its ID for your code. Later you may want a different name for it, or to archive it once the prototype ends. All of those actions are available for a workspace you created, while the Default Workspace accepts neither a rename nor archiving. Everything happens in one place: open the Claude Console and go to **Settings > Workspaces**.